**Is there a quick way to tell whether a Windows PC can run Cowork before I deploy Claude Desktop to it?**

Yes, use the Cowork readiness check. Cowork is the agentic workspace in Claude Desktop, and on Windows it depends on a virtual machine that the app manages on the device. The readiness check verifies most of the virtualization requirements for that virtual machine, and it does so without installing anything and without signing in, so you can use it while preparing a fleet for Claude for Government. Launch it as an administrator: it needs those rights to read the service logon right. Because it covers most of the requirements rather than all of them, a pass doesn't replace reviewing your policies.